Claude connects to outside tools such as Notion, Canva, Slack, Linear and Figma. Anthropic's November 20, 2025 article about the Claude apps named these five and added "and more," so the list is not complete. The connections serve two purposes, according to Anthropic: Claude can pull in context from the tools, and it can take action directly.